A graduate student in linguistics spends her afternoons switching between a conversation with Claude and a browser tab where she looks up openly shared machine learning models. She would like Claude to reach that information itself, and she wonders whether anything exists for it.

The Hugging Face listing in the Claude marketplace addresses this. Found at claude.com/marketplace/plugins/hugging-face, it carries the line "Access the Hugging Face Hub and thousands of Gradio Apps" and states that it provides access to Hugging Face Hub information and Gradio AI applications. So it covers two things: information from the Hub, and the Gradio applications, which number in the thousands.

To set it up, she opens the listing page and uses the "Add to Claude" button, which opens in a new tab.